**Do I switch on Claude's web search once, or on every call?**

*Python SDK, Messages API. I figured search was something I'd configure at startup and then forget about.*

It's set per request. Each Messages API call that should be able to search needs a web search entry in its `tools` list:

```python
import anthropic

client = anthropic.Anthropic()

response = client.messages.create(
    model="claude-opus-5-6",
    max_tokens=4096,
    messages=[{"role": "user", "content": "What's the weather in NYC?"}],
    tools=[{"type": "web_search_20250305", "name": "web_search", "max_uses": 5}],
)
print(response)
```

`type` picks the tool version, and `web_search_20250305` is basic web search. `name` is `web_search`. The optional `"max_uses": 5` limits this turn to five searches. The API runs the searches itself and hands the results to Claude, here `claude-opus-5-6`, and the final response includes citations for the sources drawn from those results.